A partner at a small venture fund keeps her relationships in the Carta CRM, Carta's system for tracking investors, companies and deals. After a day of meetings she would rather say what she wants in plain sentences than work through records one at a time, and she asks a colleague whether anything lets her do that.

Her colleague points her to Carta CRM, a plugin listed in the Claude marketplace on claude.com. The plugin lets users manage the Carta CRM conversationally, which means she states a request in ordinary language. It works through the Carta CRM MCP Server, so her requests reach the CRM by way of that server. To find it, she opens the listing at https://claude.com/marketplace/plugins/carta-crm, which offers an install option and a link to view the plugin's source.